# Questions and answers: identifiers and filters in TRES invoice matching

These answers describe the instructions that the `tres-invoice-bill-matching` skill, in the TRES Finance plugin for Claude Code, gives Claude for matching ledger transactions to ERP (accounting system) invoices and bills.

**How is a transaction fetched from its hash?**
With the GraphQL query `transaction(identifier: $hash, currency: "usd", limit: 1)`. The request includes `children`, the sub-transactions, with fields such as `amount`, `balanceFactor`, `isInternalTransfer`, `fiatValue`, `sender`, `recipient` and `asset`.

**Can the recipient address identify the vendor?**
No. Contact identifiers from QBO, Xero and NetSuite are internal IDs and never wallet addresses, so the skill forbids matching an on-chain recipient to an ERP contact. A vendor or customer name given by the user is passed as `freeText`. The skill prefers that over `vendor`/`customer` fields because the schema has no "resembles" filter.

**Does the user ever see a sub-transaction ID?**
The skill says never. An internal ID like `subTxId` is meaningless to the user, so Claude holds it for the mutation and names the transaction by its hash.

**Without a hash, how does the search avoid pulling the whole ledger?**
It filters `transaction` on the server by `platform`, by `timestamp_Gte`/`timestamp_Lte`, by `children_FiatValue_Between` and by `children_Asset_Identifier_In`, which takes the bill's `configuredAsset.identifier` or the invoice's expected asset. An optional `children_BalanceFactor` selects direction: `-1` for outflows (bills) and `1` for inflows (invoices).

**What if many transactions remain after filtering?**
Claude asks the user for a tighter date or a refined amount before presenting anything.